**As a study coordinator, I'd like to know how the clinical-trial-protocol skill organizes the procedures down the side of its Schedule of Activities. What groups does it use?**

Anthropic's clinical-trial-protocol skill, in the anthropics/healthcare repository, sorts the rows of the Schedule of Activities (the procedures-by-visit table in Section 1.3) into ten lettered categories with row counts:

- A. Administrative: 3-5 rows
- B. Intervention: 1-2 rows
- C. Concomitant Meds: 1 row, continuous
- D. Clinical Assessments: 5-8 rows
- E. Laboratory: 3-6 rows
- F. Imaging/Diagnostics: 2-4 rows
- G. Efficacy: 2-4 rows
- H. Safety: 2-3 rows
- I. PROs (patient-reported outcomes): 1-2 rows, if applicable
- J. Special Procedures: 0-3 rows, such as biospecimen collection and pharmacokinetic (PK) sampling